`inline-tools-2026-09-15`, the Claude API beta for defining tools in a message, affects on-demand compaction (beta `compact-2026-09-04`) when its header is on the compaction request. The returned `compaction` block then records the summarized messages' net tool changes in a `tool_changes` field. Send the block back unmodified, include that header on every request containing the block, and the changes carry over by themselves, so no tool change should be re-declared. A block with no `tool_changes` field carries none, and the tool changes have to be re-declared in a `role: "system"` message.